The bookkeeper for a family-run bakery dreads checking that the bank account and the books agree. Having seen Qonto's AI agents prepare transfers and draft invoices, he wants to know whether they handle this chore too.

At the time of the Claude case study on Qonto, that job was planned rather than delivered. The case study names banking reconciliation, the task he has in mind, as next on the roadmap for Qonto's agents. It describes reconciliation as one of Qonto customers' most painful tasks.

What Qonto had already built into its app were two agents running on Claude. The operator agent takes high-frequency work such as bulk payroll transfers and invoice drafting, with the customer confirming before anything sends. The analyst agent answers questions about past and present transactions. The bookkeeper could use those, while treating reconciliation as a stated next step.